Marta runs sales operations at a software company, and part of her job is keeping a short record of every add-on that her team asks to use with Claude. For each one she writes down where it is listed, who built it, and whether the listing carries any mark from Anthropic. An account executive has just asked her about an add-on for competitive research called Klue.

She finds all three answers on one page. Klue is a plugin listed in the Claude marketplace on claude.com, at https://claude.com/marketplace/plugins/klue. The listing says "Made by Klue", so the plugin and its maker share the same name. The listing also carries the label "Anthropic verified". Marta's entry therefore reads: plugin name Klue, listed in the Claude marketplace, made by Klue, marked "Anthropic verified".